Olu has spent most of an hour building a market-monitoring agent for his coffee import company. He wants it to run each weekday morning, but he doesn't want to wait until tomorrow to learn whether the setup works.

The design notes in cma-primitives.md for the launch-your-agent skill treat this step as the moment that shows the agent "is a *worker*, not a chat." In Claude Managed Agents, a scheduled deployment combines a cron expression, a timezone and the initial events that start each run, all set up in one call. The notes say the roughly 60-minute flow can credibly end with the founder's agent live on a recurring schedule.

They also advise testing with a manual `run` before trusting the cron. It fires immediately:

```
POST /v1/deployments/:id/run
```

The attempt is tracked as a deployment run, showing a `session_id` on success or an `error.type` on failure.